`scripts/deploy-managed-agent.sh` in `anthropics/financial-services` deploys a Claude for Financial Services agent as a Claude Managed Agent. The user exports an API key and passes the agent's name:

```bash
export ANTHROPIC_API_KEY=sk-ant-...
scripts/deploy-managed-agent.sh gl-reconciler
```

The script resolves file references, uploads skills, creates leaf-worker subagents and POSTs the orchestrator to `/v1/agents`. Subagent delegation (`callable_agents`) is a Research Preview capability, and the per-agent READMEs provide security and handoff guidance.